**Copied the viewer link, got coffee, and now it won't load. What did I break?**

*I ran `ant beta:sessions connect <session-id> --web` for a Managed Agents session and opened the address about five minutes later.*

You ran past its time limit. The URL that the `ant` CLI prints for the local session viewer works once, and that one opening has to happen within two minutes. Run the same command again to get a usable address, then open it promptly.

Once the viewer is up in a tab, reloading that tab is fine. Opening it anywhere else, such as another browser, counts as a new opening, and for that you need another run of `ant beta:sessions connect <session-id> --web`.